**Tiny worry: there's a Connect prompt on the server card. Will the greeting test fail if I skip it?**

Skip it. While you attach the sample server during the MCP tunnels quickstart for Claude Platform (research preview), the MCP server card in the Claude Console may display **Connect** or **Needs vault**. Neither calls for action in this exercise, because the sample `hello-server` requires no authentication.

Carry on by selecting an environment, clicking **Create session**, and asking Claude to greet with the `hello` tool. Keep the reason in mind when you move beyond the demo: the advice to ignore those labels rests on the sample server having no authentication, and it is given for the quickstart only.